**`updated_at` on a Claude Tag Slack workspace**

`updated_at` is the time Claude Tag's record of a Slack workspace last changed, returned as a date-time by the beta Claude API. It moves on every change to a setting. It can also move when something that no response holds changes, so a later value says to read the workspace again and does not prove that a setting changed. Attaching or detaching a Bundle does not by itself move it.